**Top-level `cache_control` in a Python Messages API call**

`cache_control` set at the top level of a Claude Messages API request switches on automatic caching, the easiest way to enable prompt caching. In the Python SDK it is one argument:

```python
import anthropic

client = anthropic.Anthropic()

response = client.messages.create(
    model="claude-opus-5-6",
    max_tokens=1024,
    cache_control={"type": "ephemeral"},
    system="You review short stories and comment on their structure.",
    messages=[{"role": "user", "content": "What makes an opening scene work?"}],
)
```

The alternative is explicit cache breakpoints, where at least one individual content block carries the same `cache_control` value. Either route opts the request in to caching.